`data` and `next_page` are the top-level fields returned when you list versions of Anthropic's zero data retention (ZDR) eligibility list on the Claude API (beta `platform-efs-attestation-2026-11-05`). Entries in `data` carry `type`, `id`, `policy`, `created_at`, and `file`. Compare `size_bytes` and `sha256` inside `file` with the downloaded CSV before using it, and download the whole file again if either differs.

```json
{
  "data": [
    {
      "type": "eligibility_list",
      "id": "elst_011CZkZEw1jJdr7oATSiWoB2",
      "policy": "efs_edc_20261119",
      "file": {
        "size_bytes": 8012345,
        "sha256": "9f86d081884c7d659a2feaa0c55ad015a3bf4f1b2b0b822cd15d6c15b0f00a08"
      },
      "created_at": "2026-12-01T17:00:00Z"
    }
  ],
  "next_page": null
}
```